**Q: I lead a team and we're about to start passing around things we've built in Claude Cowork. Is there training on doing that carefully?**

Claude Academy addresses this in "Sharing and safety in Claude Cowork", the fourth lesson group of the course "Introduction to Claude Cowork". Three lessons there match your situation:

- "Best practices for working safely"
- "Validating skills for plugins"
- "Share what you build with your team"

In this course, skills are a way to teach Claude Cowork your way of working, and plugins are a way to encode a team's expertise. Both are introduced earlier, under "Make Claude Cowork yours". After the three lessons above, the course continues with "Wrap up and next steps" and then the quiz.